Silent server-side substitution of the model would make every comparison in an eval of a Claude-powered app invalid. A config file records only what was requested, so it cannot reveal what actually handled the requests. The way to find out, before iterating on the app, is to run one smoke case and inspect the response itself, where the serving model is reported in the `model` field.